A backend engineer named Aisha works at a logistics company that routes Claude Code through Amazon Bedrock. After opening a fresh terminal, she gets `Could not load credentials from any providers` and wonders whether to reinstall.

That message, seen when Claude Code is set up for Bedrock, most likely means the AWS CLI isn't authenticated in her current shell. Before touching the install, she should test whether her AWS credentials are valid by running this command in the shell where she starts Claude Code:

```bash
aws sts get-caller-identity
```

The check is about AWS credentials, which Claude Code needs in order to reach Bedrock. If they turn out to work in her terminal but the VS Code or JetBrains extension still fails, the IDE process probably didn't inherit her shell environment.